Claude Opus 5.6, unlike Claude Opus 5.5 and Claude Sonnet 5.6, depends on the data-retention setting of the organization or workspace. Under zero data retention (ZDR) or retention shorter than 30 days, it returns `400 invalid_request_error` ("In order to access this model, your organization or workspace must have data retention enabled."). The exception is an organization that Anthropic has authorized to use Claude Opus 5.6 with ZDR. When the model is reached through a cloud platform, 30-day retention may need turning on.